**`--dangerously-skip-permissions` with Claude Code channels**

`--dangerously-skip-permissions` is a Claude Code flag that bypasses most permission prompts. It is relevant to channels, the research preview feature in which an MCP server pushes events into a running session, because a prompt otherwise pauses the session while you are away. Use the flag for unattended operation only in environments you trust. It does not remove every check: the actions that no mode auto-approves still apply.